**Architecture decision record: kickoff events for a warehouse operations platform**

**Status.** Accepted.

**Context.** We are building four workloads on Claude Managed Agents (beta). A session can open with `user.message` or with `user.define_outcome`. The second creates an *outcome*: we state in a rubric what "done" means, and the harness iterates, grades and revises until the rubric is met, `max_iterations` is reached, or the run is interrupted.

**Decision.** The test is whether the session's job is one deliverable, meaning an artifact, report, PR or dataset.

| Workload | Kickoff | Reason |
|---|---|---|
| Floor assistant answering staff questions | `user.message` | It answers a stream of questions, and a short answer is not a deliverable. |
| Hourly run escalating delayed-shipment tickets | `user.message` | Its work is changing records in an outside system. |
| Weekly stock report, posted afterward | `user.define_outcome` | It produces a report, and posting it does not remove the outcome. |
| Monthly run that files tickets and writes an audit dataset | `user.define_outcome` | It does both, so the artifact decides. |

**Rejected alternative.** Operations asked for every assistant answer to be verified because wrong bin locations are costly. We considered an outcome per answer, a checker agent and a re-check loop in our client. All three are ruled out for conversational, Q&A, support and solver agents, however much accuracy matters.

**Consequences.** The two artifact workloads each need a rubric. If we later add an agent that opens a PR for each reported issue, every request becomes its own deliverable and its session gets an outcome.